Counsel for a landscaping company recalls that his state changed its contractor rules at some point and worries about getting an analysis built on an outdated standard. Step 2 of the worker-classification skill in Anthropic's employment-legal plugin is aimed at that risk. Before applying anything to the facts, Claude is told to research the currently operative classification test or tests for each jurisdiction and purpose identified in intake.

For each test, Claude is to cite the controlling statute, regulation or case, note the effective date of each rule and whether it has been recently amended, and verify currency. Where Claude is uncertain about the current state of the law in any jurisdiction, the instruction is to flag it for attorney verification: "do not state a test you haven't confirmed." The lawyer gets either a cited, dated rule or a flag telling him to check.